**Automatic resuming skips three request types**

Automatic resuming is the Claude SDK behavior that continues paused turns under the Resumable Messages beta without extra code from you. Three kinds of request fall outside it:

- token counting
- the Message Batches API
- requests where you set `thread` yourself and don't use the thread helper

In the C# and Go SDKs, that last field is named `Thread`.